When an MCP server has to call a third-party API on a user's behalf, two apparent routes are closed. Token passthrough is explicitly forbidden by the Model Context Protocol's Security Best Practices, and MCP authorization handles only the client's access to the server, not the server's access to a third party. The external OAuth flow therefore requires its own secure mechanism. Proposal SEP-1036, created on 2025-07-22 and now a Final historical record, gave this need as a motivation for URL mode elicitation, an out-of-band browser interaction that bypasses the MCP client.